Before recommending a video plugin to her marketing team, Grace wants to see which operations it exposes for managing work from start to finish. The Cardboard plugin's page in the Claude marketplace lists its tools by name. Those whose names concern projects, timelines and jobs are:

```
create_project
list_projects
project_status
apply_timeline
check_timeline
print_timeline
export_video
job_status
cancel_job
account_usage
docs
```

The page gives only the names, without parameters. Three refer to projects, which Cardboard saves to the user's account. Three refer to the timeline. The others cover exporting, job status and cancellation, account usage and documentation. Grace can see from the list that Cardboard includes named tools for creating a project and exporting a video.